Under the NIH/FDA protocol template of the clinical-trial-protocol skill in Anthropic's anthropics/healthcare repository, an evaluation of whether an adverse event is related to the study intervention must consider other etiologies, meaning other causes. The template names the natural history of the underlying disease, concurrent illness, concomitant therapy, study-related procedures, accidents and other external factors. It also states a standing principle: "In a clinical trial, the study intervention must always be suspect."